**Q: Is a heading like "habitability" enough for the Issue part of a clinic memo?**

Not under the `memo` skill in the legal-clinic plugin of Anthropic's anthropics/claude-for-legal repository. It tells Claude to state each legal issue as a full question rather than a topic label. The skill's own example replaces "habitability" with "Can the client assert a habitability defense to the eviction based on the broken heater, and if so, does it offset the rent owed?" These questions are drawn from the intake summary and case notes. When a case has multiple issues, each one gets its own IRAC block, meaning its own Issue, Rule, Application and Conclusion.